**When the end customer holds the EFS key and bucket**

Under Enterprise Frontier Safeguards (EFS), a beta feature available with Claude Models on Google Cloud (Google managed), a platform's end customers ordinarily share the platform's bucket and encryption key for each region. An end customer can instead hold its own. The platform begins by requesting the complete steps from its account team.

The mechanism is the data controls API, itself in beta, which records the key and bucket on the end customer's user profile. Safety Cases, raised when automated review detects possible misuse, land in that customer's own bucket.

Configuration cannot happen immediately. The customer first demonstrates that it owns the Google Cloud project where the key or bucket resides, and Anthropic approves the customer. An attempt made before both are done gets a 400 error.

The credential comes from the platform's side. Changing these settings takes the access token of a user or service account holding the admin role in the platform's Anthropic organization. A 404 response from the calls is a matter for the account team.

Responsibility for a key or bucket outlasts its place in the settings. Suppose the platform replaces the customer's bucket through the API, removes it, or turns off the key. The holder must still keep that resource working in Google Cloud, since Anthropic needs it for the data stored so far.